# Design note: an Office agents usage dashboard for a Claude Enterprise organization

**Goal.** Show how staff use Office agents across Microsoft Office apps, using traces exported to our own OpenTelemetry collector. Our users sign in with Claude accounts under Claude.ai Enterprise (OAuth).

**Scoping.** Each span has the resource attribute `service.name`, fixed at `office-agent`, so that is our base filter. `service.version` is also on each span but is fixed at `1.0.0`, which makes it useless for telling builds apart. We use the third resource attribute, `git.sha`, the build commit identifier, for that.

**Primary dimensions.** Panels split by `agent.surface` and `agent.vendor`, two labels found on all spans. We rename the surface values for display: `sheet` as Excel, `doc` as Word, `slide` as PowerPoint, `mail` as Outlook. The vendor value is `m`, meaning Microsoft.

**MCP health panel.** The source is `agent.query`, the root span of each turn. We chart `mcp.connected_count` and `mcp.failed_count` against `mcp.configured_count`, and break down `mcp.fetch_status` into success, error, timeout, no_auth and not_attempted. `mcp.fetch_duration_ms` and `mcp.fetch_http_status` describe the MCP registry fetch. For drill-down we show `mcp.servers`, which holds serialized server names, tool counts and error messages and is tagged [content], meaning user-generated data.

**Attachments panel.** The root span also summarizes each turn's files. `file.upload.count` and `file.upload.total_bytes` give volume, while `file.upload.image_count`, `file.upload.document_count` and `file.upload.other_count` give the mix by type.

**Known limit.** The MCP and attachment attributes exist only for Claude account sign-ins. If this dashboard is reused for a deployment on Amazon Bedrock, Google Vertex AI or a gateway, those two panels will have no data, while the scoping filters and surface labels still work.